`IZoomVideoSDKShareAction` is the Zoom Video SDK object that represents a specific share stream. The Windows singleton hierarchy guide in the Zoom plugin of Anthropic's knowledge-work-plugins repository gives it two limits: it is valid only within the callback context, and an app cannot navigate to it through user objects. It arrives as a parameter of `onUserShareStatusChanged`, which is therefore where share subscription happens.